A wine-shop recommendation agent already starts from two values that Terraform prints. The team has since added a vault of credentials and a memory store of tasting notes to the configuration, and it wants each run tied to one particular revision of the agent. A developer is about to hard-code the extra identifiers in the app.

Terraform outputs serve here too. A Managed Agents session requires the agent's `id` and the `environment_id`, and it can also name three optional things:

- the agent's `version`
- the `vault_ids`
- any memory stores to mount, given as `resources`

Because the Anthropic Terraform provider (`anthropics/anthropic`) has no session resource, these values reach the session through outputs. The developer outputs each one that the session uses from the same configuration, and the app includes them when it calls the SDK's method for creating a session.